# Briefing: Data-Quality Signals in TRES Finance raw_data Tabs

**Subject.** The `tres-report-analyzer` skill of the TRES Finance plugin for Claude Code follows a playbook of checklists when analyzing TRES report XLSX exports. Several checklists direct Claude to the raw_data tab to count missing or suspect entries.

**Missing prices.** In Ledger Reconciliation, where raw_data may or may not be present, Claude counts False entries under Has Price?. The playbook's reason is that missing pricing causes fiat check gaps. The Asset Balances, Historical Balance Format and Asset Balances V2 reports share one checklist, which defines a missing price as a fiat value of 0 alongside a token amount above 0.

**Slippage and repeat failures.** Ledger Reconciliation's Slippage (T) and Slippage ($) columns, in token and fiat terms, are filtered for non-zero values, and Claude reports the count and total. It also looks for a wallet, platform or asset that recurs among the failures.

**Incomplete transactions.** For Realized Gains & Losses (`EXTENDED_RAW_TRANSACTIONS`), Claude counts transactions that lack cost basis data and those that are unclassified. It reports these with the transaction count and date range, the largest single transaction by fiat value, and total realized gains versus losses. This report also has Summary Per Year, Summary Per Asset and Summary per Tx Activity tabs, the last broken down by classification such as trade, transfer or fee.

**Odd balances.** In the three balance reports, Claude reports negative balances, unverified tokens (Is Verified = False), Reconciled versus Not Reconciled counts, and total unrealized gains or losses. An entry with zero balance but non-zero cost basis is a fully disposed asset still showing in the ledger. Total portfolio fiat value and the top 10 holdings come from the pivot tabs.